Claude Design, Anthropic's product for building visuals from a description, can be used in any conversation with Claude. That includes sessions in Claude Code and the Artifacts tab. All of the product's features come along in those places, including on-canvas editing, which means changing the design on the canvas itself. Anthropic's product page lists support for Claude Tag as coming soon.